Accelerator types, machine types and images each have a listing tool in one Claude marketplace plugin: `list_accelerator_types`, `list_machine_types` and `list_images`. Disks get three tools of their own, with `list_disks` for listing, `get_disk_basic_info` for basic information and `get_disk_performance_config` for performance configuration. The plugin that carries all six is the MCP server listed as Google Compute Engine.